When Claude fetches a call summary from Gong inside a Claude Tag channel, whose credential does it use? It uses its own, not any person's. An admin saves a Gong access key and secret for Claude, and Claude connects to Gong with that pair. This is how the Gong connector in Claude Tag handles identity: the connection is Claude's, whoever happens to be asking in the channel.